**Full-screen and partial `drawWebView` calls in Zoom camera mode**

`drawWebView` can fill the user's camera feed in the Zoom Apps SDK Layers API. The app starts camera mode, then sizes the webview from `config.media.renderTarget`, which defaults to 1280 by 720. The partner-built Zoom plugin's Layers API reference (Anthropic's knowledge-work-plugins repository) shows:

```javascript
const config = await zoomSdk.config({ /* ... */ });
await zoomSdk.runRenderingContext({ view: 'camera' });

await zoomSdk.drawWebView({
  x: 0,
  y: 0,
  width: config.media.renderTarget.width,   // Default: 1280
  height: config.media.renderTarget.height,  // Default: 720
  zIndex: 2
});
```

For an overlay on the bottom third only, it uses `x: 0, y: 480, width: 1280, height: 240`, also at `zIndex: 2`.